`/checkpoint-status` is one of the commands included in Diversion, a plugin in the Claude marketplace that links Claude Code conversations to commits in Diversion and synced Git repositories. Running it shows the Diversion plugin's checkpoint state, and what it reports applies to the current session.

```
/checkpoint-status
```